**Glossary: Terms Used When Auditing an Eval for a Claude API Application**

An eval scores models, prompts or configurations against a set of test cases. These terms come up when checking whether one can be trusted.

**Task design.** The checks on the cases themselves: what each one asks, what counts as a correct answer, and whether the whole set can separate the systems under comparison.

**Harness design.** The harness is the scaffolding around the cases, and this group of checks asks whether that scaffolding is right.

**Grader design.** The grader produces scores, so these checks ask whether the scoring is right.

**Metrics hygiene.** The question here is whether cost and latency are being measured correctly.

**Detectability.** An audit also asks whether the eval can pick up the particular change being tested. Put differently, is there enough signal to support the decision that depends on it?

**Tiered case audit.** A harness and a grader are code, so a reviewer can read them from first line to last. A case set may run to hundreds of items, and reading each one inline is the wrong method. The work is split three ways instead:

- Tier 1 is a script that covers every case.
- Tier 2 is a close read of a sample.
- Tier 3 is one model call per case.

**Per-case LLM auditor.** This is the name for tier 3, intended for sets beyond a few hundred items. Every case is sent in an isolated model call with a tight audit prompt, a structured verdict comes back from each, and the verdicts are aggregated. For N cases the cost is roughly N cheap-model calls, so ask the eval's owner before running it.